An organization that already has a bucket is allowed to use it for a new Enterprise Frontier Safeguards (EFS) workspace on Claude Models on Google Cloud (Anthropic managed). EFS is in beta. Reuse can cost you a verification signal, though. If some other workspace is already sending data there, fresh objects under `safeguards-data/slab/` aren't proof that the new workspace's storage change is in effect. The step to take before real traffic starts is to ask the Anthropic account team.